Writing every JSON file from scratch is not necessary to populate the empty data directory in the freeform breakout of Anthropic's Agent SDK workshop. The easiest path has two steps: copy the data directory of another breakout that resembles the use case, then edit the copied JSON to fit the scenario. For data taken from the `customer-support` breakout, the copy command is:

```bash
cp ../customer-support/data/* .
```